**Q: I want the 10 best chunks per query. How many should I pull before reranking, and which reranker does the Claude Cookbook use?**

Following the Claude Cookbook guide "Enhancing RAG with contextual retrieval" (September 13, 2024), pull 100. Its reranking pipeline has three steps:

1. Over-retrieve 10x more results than needed.
2. Score all candidates with Cohere's `rerank-english-v3.0` model.
3. Return only the top-k highest-scoring results, where k is the number you need.

In the guide's Python code, `db` is the contextual embeddings vector database, `co` is the Cohere client, and `documents` holds the candidates' text:

```python
semantic_results = db.search(query, k=k * 10)

rerank_response = co.rerank(
    model="rerank-english-v3.0", query=query, documents=documents, top_n=k
)
```

With `k` set to 10, the search returns 100 candidates and `top_n=k` keeps 10.